`allowedProviders` is a Claude Code setting with its own rule for multiple managed sources. That rule decides how a list set on the machine combines with a server-managed list, meaning one delivered from claude.ai. The Scope note in the key's settings reference entry describes the combination, so check it before deploying lists in both places. Claude Code v2.1.285 or later is required.